For a lunchtime talk, a coding instructor wants the audience to watch the browser window while Claude works through a page. The Browser Toolset Quickstart in anthropics/claude-quickstarts controls this with an environment variable: setting `HEADLESS` to `0` makes the browser visible.

```bash
HEADLESS=0 python run.py "Open example.com and tell me the heading"
```

He should expect Chromium to open with two tabs. One is Chromium's own blank start-up tab, and the other is the tab that the driver, the code running the model's browser calls, works in. Two more variables help him set up the demo. `MODEL` sets the model to run, and `CHROME_PATH` selects a specific Chromium binary.